Response handling written for Claude Haiku 3 or Claude Haiku 3.5 needs two additions when the model changes to Claude Haiku 5.5. The Claude API Messages response reports why output ended through its `stop_reason` field, and migrated code has to be ready for two values there. Review the place where the application inspects that field and add handling for both of these stop reasons:

```text
refusal
model_context_window_exceeded
```